Each run of a comic-book lettering agent happens in a container that is discarded at the end. So that style notes survive, the developer planned a shared host folder mapped into every container.

That mapping can be dropped. The setup is the sandbox-per-session pattern for Claude Managed Agents (beta) self-hosted sandboxes, in which every session gets its own sandbox. Style notes belong in a memory store attached to the session. The worker downloads the store into the sandbox and syncs the agent's changes back, and the store holds the lasting copy of every memory. Bind-mounting the memory directories to the host is therefore not needed.

What the sandbox image does need is a writable `/mnt/memory`. Leave the per-store directories out of the image, because the worker creates them and fails the work item when something already occupies a store's path.